A developer writing his first review automation is unsure how to begin. He does not know whether the assistant should read the changes first or fetch the branch first, or which commands supply the background.

The `review-pr` slash command in the anthropics/claude-cookbooks repository settles this in its first two steps. It tells Claude to start by checking out the pull request with the GitHub CLI:

```
gh pr checkout $ARGUMENTS
```

Next, Claude is told to gather context by getting the PR details with two more calls:

```
gh pr view $ARGUMENTS
gh pr diff $ARGUMENTS
```

In all three lines, `$ARGUMENTS` stands for the PR number or URL that the user supplied. Both steps come before any analysis, because the following step passes the diff and changed files to a code-reviewer agent.